**The jdtls-lsp plugin for Claude Code**

A language server is a program that analyzes source code in one programming language and offers services about that code to an editor or coding tool. The jdtls-lsp plugin brings a Java language server to Claude Code. It is kept in the `plugins` folder of Anthropic's claude-plugins-official repository on GitHub, the folder that holds plugins developed and maintained by Anthropic.

The server behind the plugin is Eclipse JDT.LS. With it, Claude Code gains code intelligence and refactoring for Java. The plugin lists one supported file extension, `.java`.

One requirement applies to the machine that runs the server: Java 17 or later. The Java installation has to be a JDK (Java Development Kit). A JRE (Java Runtime Environment) alone does not meet the requirement.

The plugin's README points to two projects for more information. The first is Eclipse JDT.LS itself, hosted on GitHub as eclipse-jdtls/eclipse.jdt.ls. The second is the VSCode Java Extension, hosted as redhat-developer/vscode-java, which the README describes as using JDT.LS. A developer who has worked with that extension in VS Code has therefore already used the language server that jdtls-lsp supplies to Claude Code.